A missing helper explains why two Claude API clients cannot summarize their history locally. Client-side summarization depends on a `tool_runner`, and there is none in the command-line interface or in the Rust SDK, so `compaction_control` has nowhere to be set. Anyone working from the terminal or from Rust code still has an alternative for long conversations: Anthropic's servers can do the compacting, and for the CLI that requires no integration work on the SDK side. That alternative is server-side compaction.